A customer asks a follow-up question, and the Claude Messages API already holds the earlier exchange in a message thread (beta), its short-lived server copy of a conversation. The next call can be small: the one new user message, the beta name again, and a pointer to the last reply's `id`. It omits the system prompt and tool definitions, since including either fails with a 400 even when the value is `null`. A call shaped this way is a continue request, shown here with the Python SDK.

```python
previous_id = reply.id
reply = client.beta.messages.create(
    model="claude-opus-5-6", max_tokens=16000, cache_control={"type": "ephemeral"},
    messages=[{"role": "user", "content": "How long does standard shipping take?"}],
    thread={"type": "continue", "previous_message_id": previous_id},
    betas=["message-threads-2026-08-12"],
)
```